Transformer attention patterns naturally weight the edges of the context window, the text a model works from, more heavily than its middle. This weighting explains why large language models tend to miss information placed midway through a long context. The tendency is structural rather than a quirk. People prompting Claude with long inputs are therefore advised to place what matters most at the beginning and end, and not to count on everything in between receiving equal weight.